Before a product launch, an operations lead at a game studio wants to know which mockups exported from design projects can be opened by anyone holding the link. So far he has been messaging designers one by one.

The Compliance API answers this through `GET /v1/compliance/activities`. When Claude Design content is published as a claude.ai artifact, the feed records a `design_project_artifact_published` activity with an optional `is_public` field. It is true when the artifact is publicly viewable after that call, meaning anyone with the link can see it, and false when it is not. A publish event does not by itself mean public exposure: by default, a newly published artifact is visible only to the person who published it.

An excerpt of a record he would follow up on:

```json
{
  "type": "design_project_artifact_published",
  "design_project_id": "design_proj_01HX...",
  "is_public": true
}
```

The field can also be null or missing, so his script should handle that.